**Fields of a paused Resumable Messages response**

Resumable Messages (beta, Claude API) returns a paused response with three fields to read. `content` holds the complete blocks. `incomplete_content` holds unfinished items, such as an `incomplete_text` item. `stop_details.resumption` has the type `available` and the resumption token, which stands for the incomplete block. For example, a response that stops with `stop_reason` `max_tokens` might have a finished `thinking` block in `content` and the cut-off text in `incomplete_content`.